**Cancel a Message Batch (Claude API)**

Cancel a Message Batch is the Claude API endpoint for canceling a batch of Message creation requests. It is invoked with `POST /v1/messages/batches/{message_batch_id}/cancel`, where `{message_batch_id}` identifies the batch. The timing condition is that batches may be canceled any time before processing ends. The method is `POST`, whereas the separate Delete a Message Batch endpoint uses `DELETE`.

```
POST /v1/messages/batches/{message_batch_id}/cancel
```